A handler that matches only on event type and tool name would run every custom tool call an agent emits in Claude Managed Agents, including calls evaluated as `ask` or `deny`. Those two outcomes require their own handling and must not fall into the path that executes the call immediately with host credentials. Only an `agent.custom_tool_use` event evaluated as `allow` belongs there. The field that carries the outcome is `evaluated_permission`, checked in TypeScript as `event.evaluated_permission === 'allow'`.